A solar-panel installer's C# app pulls Claude costs and tries to sort the results by project afterward. It finds nothing to sort on: `ClaudeProjectID` and `Tags` are `null` from the first row to the last.

In the Usage and Cost Analytics API, these fields depend on what the request groups by. Reports by project and project tag are in beta, under the header `analytics-usage-cost-2026-08-24`. The field `claude_project_id` is `null` on every row unless the request groups by it, and `tags` is `null` on every row unless the request groups by a tag. The app should add the project, a tag, or both to the request's group-by values.

SDK spellings differ by language. The project field is `claudeProjectId` in Java, `claudeProjectID` in PHP and `ClaudeProjectID` in C# and Go. The tags field is `Tags` in C# and Go.